Finance director Colette approves software costs for a media company on Claude Enterprise. She worries that once Claude starts running code and building files in ordinary conversations, the bill will be unpredictable, and she has asked team leads to police usage with a shared spreadsheet.

Built-in spend controls cover this. Pricing for the unified Claude experience, which merges Chat and Cowork, stays usage-based, and the spend controls the organization has today apply. Her concern has a basis: depending on the task, agentic work such as running code can use more tokens than a quick chat. Admins can set spend limits at the organization, group, and member level. For a team like the video desk, where some people use far more than others, a pooled group budget gives the group one shared monthly amount to draw from.